The `bedrock-runtime` endpoint is where Amazon Bedrock serves Claude Opus 5.6 and Claude Sonnet 5.6, and it is the only place unless Anthropic's docs add Mantle. Claude Fable 5.2 and Claude Mythos 5.2 are confined to that endpoint as well. For the two 5.6 models this means the endpoint's own limits need checking, in addition to what Bedrock supports in general, before code depends on a feature.